Under the surface label CLI (command-line interface) and the department label Engineering, Anthropic's Claude changelog carried an announcement of a new Claude Code command. That command was `/goal`, which has Claude continue looping until a completion condition, such as all tests passing, is met. The announcement bore the title "Set a goal and Claude Code keeps working until it is met".